**Q: I need a large batch of marketing pieces, some of them long. Which agent in Claude's Brand Voice plugin is built for that kind of job?**

That is the content-generation agent. Within the Brand Voice plugin in the Claude marketplace, it generates brand-aligned sales and marketing content by applying brand guidelines to specific content requests. Its description names long-form content and batch generation among the cases it is intended for, so both parts of your job match. It is one of the plugin's five agents, alongside conversation-analysis, discover-brand, document-analysis and quality-assurance.